# Glossary of Anthropic Ruby SDK building blocks

These entries cover terms that appear when a Ruby application uses the Claude API through the `anthropic` gem.

**`Anthropic::BaseModel`.** Parent class for a tool's input schema. Fields are declared one per line, as in `required :lhs, Float`.

**`Anthropic::BaseTool`.** Parent class for the tool itself. A subclass names its schema with a line such as `input_schema CalculatorInput` and defines `call(expr)`, reading values such as `expr.lhs`.

**`Anthropic::InputSchema::EnumOf`.** Field type for a fixed list of choices, for example `required :operator, Anthropic::InputSchema::EnumOf[:+, :-, :*, :/]`.

**`connection_pool`.** The gem that supplies connection pooling for the SDK.

**`net/http`.** Ruby's standard-library HTTP client, which serves as the SDK's transport.

**Server-Sent Events (SSE).** The mechanism behind streamed responses. `anthropic.messages.stream` takes `max_tokens:`, `messages:`, and `model:`, and `stream.each { |message| puts(message.type) }` walks through the resulting events.

**Streaming helpers.** Conveniences on the stream object, among them accumulation and SDK-specific events. `stream.text.each { |text| print(text) }` skips everything except the text.

**Tool runner.** A helper in the beta namespace that runs the tool execution loop automatically. It receives tool instances:

```ruby
anthropic.beta.messages.tool_runner(
  model: Anthropic::Model::CLAUDE_OPUS_5_6,
  max_tokens: 1024,
  messages: [{role: "user", content: "What's 15 * 7?"}],
  tools: [Calculator.new]
).each_message { |message| puts message.content }
```

Here `Calculator` is an `Anthropic::BaseTool` subclass defined by the application.

**YARD, RBS, RBI.** The three formats in which the gem ships its comprehensive types and docstrings.